**Q: What do I need in place before I add `anthropicGoogleCloud` to my gateway's upstreams?**

Three things have to be done before a Claude apps gateway gets an `anthropicGoogleCloud` upstream, the provider for Claude Models on Google Cloud (Anthropic managed):

1. Upgrade your gateway replicas to Claude Code v2.1.307 or later.
2. Set up the Claude Models on Google Cloud (Anthropic managed) service in a Google Cloud project.
3. Grant `roles/claude.user` on that same project to whichever identity the gateway's Google credentials resolve to.

After those steps, add the upstream entry to `gateway.yaml`. The role here is `roles/claude.user`; `roles/aiplatform.user` is the one used for a `vertex` upstream to Google Cloud's Agent Platform.